**Claude Tag memory in public Slack channels**

Claude Tag, through which Claude works in Slack channels, changed how its memory handles public channels, according to the Claude Code 2.1.268 changelog. Each public channel now keeps its own notes. Claude no longer recalls notes that it saved in other public channels. Workspace notes are unaffected by this separation and stay shared.